**Does the problem-selection workflow plan for things going wrong?**

It does, in Phase 7 of the Skill 9 Meta-Framework in the Bio-Research plugin's scientific-problem-selection skill. The phase is Adversity Preparation, uses Skill 6, and runs about 2 days. You anticipate likely failure modes, identify an upgrade opportunity for each one, map your project ensemble (the family of related projects), create crisis response protocols, and write an Adversity Playbook of 2-3 pages. The checkpoint asks two things: whether you are prepared to see adversity as opportunity, and whether you have planned how to upgrade the project, not just fix it.